**How the Bun rulebook was written**

The rulebook for Bun's Zig-to-Rust migration, meaning the set of rules for translating the code, was created by Jarred Sumner, co-founder of Bun and Member of Technical Staff at Anthropic. He built it by chatting with Claude and forming a policy for each area of ambiguity. Sumner also used eight subagents, designed specifically to review for 8 different categories of common failure modes, which were based on his own intuition. Anthropic describes this work in its July 16, 2026 article on large-scale code migrations with Claude Code.